**Comparison: three skills for a sheet that gives the wrong result**

Google Sheets Skills - Automations.app, a Claude marketplace plugin, includes several skills for spreadsheets that misbehave. The plugin holds the Verified developer tier, the marketplace's label for plugins whose developer has had its identity verified by Anthropic. The table compares three of its skills as the listing describes them.

| Skill | What it works on | What it does |
|---|---|---|
| google-sheets-array-formulas | Spilling formulas in Google Sheets | Designs and troubleshoots them |
| google-sheets-api-read-planning | Google Sheets API range reads and authorized reporting | Plans the reads and debugs the reporting |
| google-sheets-data-cleaning | Messy Google Sheets exports | Cleans them with reproducible rules |

The formula skill deals with logic inside the sheet. A spilling formula is one whose result fills several cells. For this work the listing names ARRAYFORMULA, FILTER and MAP, and it also names simple scalar formulas, which return a single value.

The API skill deals with data that is read from the sheet. Its debugging role has two stated conditions: the reporting is authorized, and there is a difference in values, formulas, or ranges.

The cleaning skill deals with the exported data itself. Its rules address types, dates, blanks and duplicate rows, and the listing calls those rules reproducible.

The three skills therefore differ in where the problem lies: in a formula, in an API read or report, or in the contents of an export.